**Provider differences that change your issuer entry**

A self-hosted Claude Managed Agents server trusts an OpenID Connect (OIDC) provider through an issuer entry under `auth.issuers` in its settings file. Three providers need special settings in that entry.

| Provider | Quirk | Setting |
| --- | --- | --- |
| Microsoft Entra ID | A person's `sub` differs per client application | `subject_claim: oid` |
| Microsoft Entra ID | `groups` is omitted for people in many groups | Emit only the application's assigned groups, or use `groups_claim: roles` |
| GitHub Actions | One issuer URL for all customers | `groups_claim` set to a claim such as `repository_owner_id` |
| Google | One issuer URL for all customers, and tokens have no groups | `groups_claim: sub` |

The Entra ID settings address identity and role matching. Without `oid`, one person would be recorded as several creators. Without the `groups` claim, a person matches no `roles` entry. The `groups_claim: roles` option requires app roles assigned to people in Entra ID, which the server then reads instead of groups.

The GitHub Actions and Google settings address security. When every customer shares the `issuer_url`, nothing but your `roles` entries keeps outsiders away, so the chosen claim must have values that only your callers hold. An `email` match fails that test, since a personal account can have a company address. This fragment uses a placeholder owner ID:

```yaml
groups_claim: repository_owner_id
roles:
  - group: "1234567"
    role: user
```

Each value is quoted and contains no `*` or `?`. Any other `roles` entry is deleted, and `default_role` is left out. One exception changes who is responsible: if your own authorization service replaces the built-in roles, the server ignores `roles`, and that service must turn outsiders away.